**Deciding whether to build a crop-and-magnify tool**

Before writing a tool that enlarges image regions for Claude, a developer can check whether the deployment already lets the model run code. If it does, building one may be redundant, because such an agent usually produces a short script to crop and magnify whenever a detail is too small. A custom tool like the Claude Cookbook's `zoom` function delivers that capability explicitly; the case in which it can often be skipped is an agent framework with code execution.